Same key or different key? That question decides how much work an encryption change takes on Claude Platform. If only the material inside the existing key changes, you are rotating, and the Claude Console stays untouched. If the key itself is another one, you are replacing, so you create a new workspace with it and move traffic there. Both cases concern the customer-managed key (CMEK), held in AWS KMS, Google Cloud KMS, or Azure Key Vault and offered through Enterprise Data Controls or the beta Enterprise Frontier Safeguards.